**Troubleshooting: problems when writing with Claude**

The fixes below follow the lesson "Write with AI, and stay accountable for what you send," the 7-minute lesson 20 of the Claude Academy course AI Fluency for Scientists (beta).

**A colleague challenges a claim that Claude worded.** The claim is yours to defend, because your name is on the message. AI can help you communicate, but responsibility for anything you send remains with you.

**A shortened version went out unread.** Read everything before sending. The rule covers text that Claude drafted, text that it shortened and text that it rephrased.

**You spent a minute on a document that takes much longer to read.** The lesson's standard is that you should not expect someone to put more time into reading something than you put into writing it. Work in pieces and in rounds instead: the structure, then each piece, then the whole, with feedback every time.

**You asked for a full draft before deciding what to say.** Begin again from structure with this prompt:

```
Don't draft it. First ask me up to three questions about what I want to say, one at a time. Then propose two different structures, each as a short outline, and tell me what each one emphasizes.
```

Select one outline and tell Claude which parts you would change.

**Too little of the thinking is your own.** Write each paragraph yourself and bring Claude in afterward. "Edit this for clarity." asks for an edit of your text. For suggestions, use: "I want this paragraph to be the best that it can possibly be. What are three things I may not be considering that would help me get there?"